No error comes back, and no saving appears either. A developer's wine-pairing widget marks its brief, unchanging sommelier instructions for reuse on the Claude API:

```json
"system": [
  {"type": "text", "text": "<short pairing rules>", "cache_control": {"type": "ephemeral"}}
]
```

The syntax is right, but the rules run to only about 300 tokens. Prompt caching has a minimum cacheable prefix that depends on the model, and a shorter prefix silently doesn't cache even when it carries a `cache_control` marker. The request succeeds as usual. The only sign is `cache_creation_input_tokens: 0`, meaning no tokens were written to the cache.

The developer should compare the prefix length with the minimum for the exact model in use. Minimums range from 512 tokens on Claude Opus 5 through 1024 on Sonnet 4.6 to 4096 on Haiku 4.5, so 300 tokens falls short of each.